Someone working on Google Cloud (Anthropic managed) who wants an enrollment link for a user profile sends the request to a project-scoped address:

```
https://claude.googleapis.com/v1/projects/$ANTHROPIC_GOOGLE_CLOUD_PROJECT/locations/global/claudeOrganization/invoke/v1/user_profiles/$USER_PROFILE_ID/action_urls
```

The request carries `Content-Type: application/json`, `anthropic-version: 2026-10-21`, a bearer token from `gcloud`, and the body `{"action": {"type": "enroll_end_user"}}`, which is unchanged from the call to `api.anthropic.com`. This address is the Google Cloud form of the Claude API's Create Action URL endpoint.